**I'd like to give Claude a little instruction that applies to just one user turn, and I'm tired of editing my history to delete it afterwards. Is there a tidier way?**

Use `clear_at` on a system message in the beta Messages API (`POST /v1/messages`). The field controls how long the system message's text stays in front of the model, and it is permitted only on `role: "system"` messages.

```json
{"role": "system", "content": "Reply in bullet points.", "clear_at": "next_user_message"}
```

With `"next_user_message"`, the text is rendered only for the user turn it follows. Once a later `role: "user"` message exists in `messages`, the model is no longer shown it. Don't delete the message: it stays in the array, and you send it unchanged. The default, `"never"`, renders the text on every request that includes it.